# Questions from a skill author whose upload was refused

These answers cover Claude Desktop on third-party (3P) when an administrator has turned on skill scanning, the check that a Claude model runs on skills that users create or upload.

**How big can my skill be?**
That depends on your organization's model list. If it includes a model that allows larger skills under a recognized ID, such as `claude-opus-5-5`, the limit is 1 MB of text. Otherwise, no text file may exceed 100 KB and the total text may not exceed 400 KB. Versions before 18.35363.0 use the 100 KB and 400 KB pair whatever the list contains.

**How do I tell which limits my device uses?**
Go to **Help > Troubleshooting > Generate Diagnostic Report**, click **Export to file**, and open `skills.txt` from the resulting `.zip` file. Look for the line that starts like this:

```
Scan size limits in force:
```

It gives both limits in bytes. Run the check on a device that has scanning on.

**My skill is small. What else blocks the save?**
The app refuses a `.git` folder, a `.zip` file nested in the upload, and any file of an unknown kind that isn't UTF-8 text.

**Is `node_modules` a problem?**
It is before version 20.24353.0, when every version-control, build, or dependency folder is refused, including `dist` and `.venv`. From that version on, `.git` is the only such folder that is refused.

**What about `.pyc` files?**
Versions before 20.10192.0 refuse them, together with `.so`, `.pyo`, and `.node` files.